So that Claude could "see" differences between screenshots, it wrote a C# MCP server for the MacCoss Lab, an integration supplying it with the diffs. The diff-only views and pixel change amplification involved were themselves added with Claude Code. All of this extends a fully automated, nearly 100% reproducible process covering more than 2,000 images: screenshot reproduction for the tutorials of the Skyline protein analysis software.